Anthropic's Enterprise AI Transformation Guide for Retail lists three quality metrics for AI pilots. The first is 95% accuracy in product information. The second is customer service satisfaction that matches or exceeds that of human agents. The third is brand voice consistency ratings. Quality is one of the dimensions of success metrics that the guide advises retailers to establish with stakeholders before launching any pilot.